**Retrospective: a weekend rollback and what it cost**

This review covers a team that runs self-hosted Claude Managed Agents and rolled back an upgrade on Sunday.

*Why a restore was needed.* The team backed up the database on Friday evening and then upgraded. On Sunday they tried to return to the old release, which refused the migrated database. That refusal is the situation a restore is meant for: the backup replaces the deployment's database, and the release that the backup came from starts again.

*Expected loss.* Everything clients wrote from the moment Friday's backup started was discarded. The cutoff is the start of the backup, and the same loss applies when a restore involves no rollback.

*Avoidable losses.*

- Agents had produced reports through the Files API on Saturday. Outputs written after a backup do not survive a restore, and nobody downloaded them while the new release was still running.
- Sessions created on Saturday lost their `/workspace` files because the team did not copy them.
- An agent that risk detection paused on Saturday was no longer paused. A restore lifts pauses applied after the backup.

*Repeated work.* Two turns were unfinished, so they ran again after the restore and repeated some tool calls.

*Actions.*

1. Download needed Files API outputs before stopping the new release.
2. Copy `/workspace` files for sessions created since the backup.
3. Follow "Keep a pause through a database restore" unless the operator is sure that no agent was paused and no sandbox was force-stopped since the backup. That procedure leads back to the ordinary restore steps.